A developer at a restaurant supply wholesaler is writing a nightly job that swaps in fresh keys for every service Claude reaches from Slack. Some stored entries turn out to be ones that her job can see but cannot change.

Those are read-only credentials in the Claude Tag Bundle, which holds credentials for outside services. The Claude Tag API (beta, Claude Enterprise organizations only) can't update or delete read-only credentials, such as ones of a type that it can't add. Their `read_only` field is `true`. The field is `readOnly` in Java and PHP, and `ReadOnly` in C# and Go. In Python she can skip them:

```python
import anthropic

client = anthropic.Anthropic()

for credential in client.beta.organization.claude_tag.bundles.credentials.list(
    "capp_011CZkZjLP1cWxj5EtMmdgbq"
):
    if credential.read_only:
        continue
    print(credential.id)
```

To remove a read-only credential, she deletes it in claude.ai.